**Overriding the Zoom Cobrowse SDK endpoint for a region or tenant**

When a Zoom Cobrowse SDK integration has to use a regional or tenant-specific SDK endpoint, an environment variable can supply the override. Setting it is not required. To find the right value, the Zoom plugin's Cobrowse SDK environment variables reference, published in the `anthropics/knowledge-work-plugins` repository, points to two places: the Cobrowse SDK documentation or the tenant's provisioning details. The `.env` key that holds this override is `COBROWSE_BASE_URL`, the only one of the reference's three standard keys marked Optional.